The NetSuite Finance Analyst plug-in is listed in the Claude plugin marketplace on claude.com. According to its listing, the plug-in provides Director-level finance analysis, and it performs that analysis on live NetSuite data. The listing states one prerequisite: the NetSuite AI Connector Service is required in order to use NetSuite Finance Analyst.